Nobody at a subtitle-timing studio can say when their agent's instructions last changed. The definition lives in a one-off C# console program on a former contractor's laptop, and the team wants changes to go through the same review as the rest of their code.

For Managed Agents on Claude Platform, the recommended approach is to keep agent and environment definitions as version-controlled files and sync them with the command `ant apply`. This is preferred over creating them from SDK code, such as the beta C# calls `client.Beta.Agents.Create` and `client.Beta.Environments.Create`. Because agents are persistent and referenced by ID, the studio's C# service only needs the IDs to start sessions with `client.Beta.Sessions.Create`. Creating agents and environments in code remains possible when it is unavoidable; in that case it belongs in setup, and the IDs get stored.